Setting up a new saved login for the Claude API takes no separate creation step in the Anthropic CLI (`ant`): signing in under an unused name creates the profile. The browser then asks you to choose an organization and a workspace. If you would rather not go through that picker, supply the workspace ID on the command line and the profile is bound to it directly. Both paths use `ant auth login --profile`, and the second adds `--workspace-id`:

```sh
ant auth login --profile research --workspace-id wrkspc_01...
```